Getting the data retention exemption without being able to accept the terms for Enterprise Frontier Safeguards (beta) is one possible result of applying from a software vendor's link. In that case, the exemption remains available wherever Legacy zero data retention applies, while Enterprise Frontier Safeguards requires a click on **Contact support**. A company using Claude through its vendor recognizes this outcome in Anthropic's Verification Portal by two pieces of wording on the application's page: **You're approved** and **Set up organizations**.